**I'm wrapping approve and deny for spend limit increase requests in one helper with the Anthropic TypeScript SDK. Can I give both branches the same return type?**

Not a single SDK type, because the two methods return different ones. Their arguments do match: each takes the ID of the spend limit increase request, then a params object.

```ts
const approved = await client.organization.spendLimits.increaseRequests.approve(spendLimitIncreaseRequestID, { ...params });
const denied = await client.organization.spendLimits.increaseRequests.deny(spendLimitIncreaseRequestID, { ...params });
```

`approve` sends POST /v1/organizations/spend_limit_increase_requests/{spend_limit_increase_request_id}/approve and returns an `IncreaseRequestApproveResponse`. `deny` sends a POST to the matching path ending in /deny and returns a `SpendLimitIncreaseRequest`. Your helper has to account for both types.